# The architecture of a custom Zoom meeting interface on the web

A web application sometimes needs to show a real Zoom meeting while controlling the page around it. The Zoom plugin, a partner-built plugin in Anthropic's GitHub repository anthropics/knowledge-work-plugins, addresses this case in a use-case guide titled "Custom Meeting UI (Web)", whose subject is building a custom video user interface around an actual Zoom meeting in a web app.

The guide's tool for the job is Component View, part of the Zoom Meeting SDK for the web. It gives four conditions that point to Component View. The application must join a real Zoom meeting. That meeting should appear inside the application's own page layout. The developer needs custom placement and styling around Zoom's meeting UI. Finally, Zoom meeting semantics, such as real meeting join and start behavior, are still wanted.

The minimal architecture has two parts, a browser UI and a backend. The browser UI begins by fetching a signature from the backend. Three SDK calls then follow in sequence. `ZoomMtgEmbedded.createClient()` creates the client. `client.init({ zoomAppRoot })` initializes it, with `zoomAppRoot` holding the page's DOM container for the meeting. The sequence ends with `client.join({ signature, sdkKey, meetingNumber, userName, password })`, which combines the backend's signature and the SDK key with the meeting number, the participant's user name and the meeting password.